The NYC maintainer meeting of the Model Context Protocol (MCP) project, held on March 31, 2026, floated a "one year supported plus one year deprecation" model, according to SEP-2596, MCP's feature lifecycle policy. The meeting recorded reluctance to commit to longer windows, given how quickly the agentic space was moving. The same discussion flagged even that model as a possible burden on SDK maintainers.